**Haiku, Fable and Mythos with raw-schema structured outputs**

Support for raw-schema structured outputs, in which Claude's response follows a plain JSON schema included in the request, extends past Opus and Sonnet to three more families.

- Haiku: `claude-haiku-5-5` and `claude-haiku-4-5-20251001`
- Fable: `claude-fable-5-2`, `claude-fable-5-1` and `claude-fable-5`
- Mythos: `claude-mythos-5-2`, `claude-mythos-5-1`, `claude-mythos-5` and `claude-mythos-preview`